Where does a developer find the issuer address that Anthropic asks for when federating AWS STS tokens into the Claude API? After outbound web identity federation is turned on, the AWS console's **IAM > Account settings** page displays it under **Get Token Issuer URL**. From a terminal with Python and boto3, this command prints the information:

```bash
python3 -c "import boto3; print(boto3.client('iam').get_outbound_web_identity_federation_info())"
```

The boto3 method doing the lookup is `get_outbound_web_identity_federation_info()`.